Quote turnaround is the metric that the RFQ-to-quote chain in the claude-for-manufacturing plugin ships against. That figure depends on knowing when the customer's request for quote arrived, so the intake form contract makes the arrival time mandatory and requires it as a timestamp that includes its zone. The header field that holds this value is `received_at`.